**A clean prefix check run, defined**

A clean run of a Claude API prefix check test is one that yields no error and no `prefix_binding_mismatch` entry in `input_transformations`. Its meaning is narrow: the thinking blocks that were checked are valid, in the sessions you ran. Four conditions make it prove nothing:

* the session produced no thinking blocks
* your code strips all thinking
* the model lacks preserved thinking, a feature of models such as `claude-opus-5-6`
* the beta header `thinking-binding-controls-2026-08-01` was omitted, and the model might let failing blocks through without an error